Amara has joined an education nonprofit as its first product manager. Years of specs and decisions sit in the team's shared wiki, which is built in Coda, and she wonders whether an AI assistant for writing specs has a place for it.

Anthropic's product-management plugin, in the knowledge-work-plugins repository, files such tools under `~~knowledge base`, a placeholder for whatever tool the user connects in that category. The included MCP server, meaning the connector to the outside tool, is for Notion. Three other options are listed: Confluence, Guru and Coda.

Coda is thus a named alternative, though not the included server. Amara would connect an MCP server for it. The plugin's `.mcp.json` pre-configures specific servers, yet any MCP server in the knowledge base category works, since the workflows refer to categories rather than to products.